**How a workflow run is billed and budgeted in Claude Managed Agents**

Dynamic workflows, a beta feature of Claude Managed Agents (beta header `managed-agents-2026-04-01`), let an agent write a workflow: a program that runs many agents and combines their results. One execution of that program is a workflow run, and its agents work in session threads.

A run carries no fee of its own. The tokens that its agents consume are charged the same way as any other tokens in the session, at the rates of whichever model used them. The run's model requests also draw on the session's budget.

When spending reaches that budget, all open runs in the session pause. The session then reports `idle` with `budget_reached`, or with `requires_action` if a tool call is waiting as well. The stop is not exact. Every thread finishes the model request that it had already begun, so a run can go past the budget by one request per working thread.

To get budget-paused runs moving again, raise the budget or remove it. Two exceptions apply. A run that an interrupt also paused does not resume from the budget change. And if the session's usage includes a model that has no list price, raising the budget does not resume the runs; only removing it does.

A pause does not stop the clock. A run lives 24 hours by default, or for the lifetime that the agent sets, and no event reveals what the agent chose. That time keeps passing during a pause, so a run left waiting at the budget can end with `timeout_error` without ever resuming.